Before approving a new tool for his team, an IT lead at a property management firm keeps an inventory of where each piece of software executes. His developers have asked for the Form.io plugin for Claude, and he needs to know whether its server component is hosted somewhere else or lives on their laptops.

The plugin's marketplace listing gives the answer. Under "What's included," it names the Formio MCP server, labeled "Formio MCP," and marks it "Runs on your computer." The server therefore runs on the user's own machine. For his inventory, he records it as software running on each developer's computer. The server is one half of the Form.io plugin; the other half is a skill library covering every endpoint in the Form.io API.